# Audit rules for a CMEK key policy on Claude Platform on AWS

A customer-managed encryption key (CMEK) on Claude Platform on AWS is an AWS KMS key whose policy admits an AWS service principal. These six rules suit a periodic audit of that policy.

**Rule 1: the principal name matches exactly.** `Principal.Service` reads `aws-external-anthropic.amazonaws.com`, the name Anthropic publishes in its documentation. Reject any name that came through email or chat.

**Rule 2: both service principal statements have `aws:SourceArn`.** Every organization on the platform shares this principal. The condition is what confines its access to workspaces in your organization's AWS account.

**Rule 3: the describe statement gets checked too.** Anthropic's sample policy gives `kms:DescribeKey` a statement of its own, where `ArnLike` is the sole condition:

```json
{
  "Sid": "AllowClaudePlatformOnAWSDescribe",
  "Effect": "Allow",
  "Principal": {
    "Service": "aws-external-anthropic.amazonaws.com"
  },
  "Action": "kms:DescribeKey",
  "Resource": "*",
  "Condition": {
    "ArnLike": {
      "aws:SourceArn": "arn:aws:aws-external-anthropic:*:<AWS_ACCOUNT_ID>:workspace/*"
    }
  }
}
```

**Rule 4: account IDs agree.** Each `<AWS_ACCOUNT_ID>` is the account that hosts the organization. That includes the one in `arn:aws:iam::<AWS_ACCOUNT_ID>:root`, which the sample's `AccountRootAdmin` statement grants `kms:*`.

**Rule 5: two kinds of condition are absent.** Flag `aws:SourceAccount`, because Anthropic's calls to the key send the source ARN only. Flag any IP-based restriction as well.

**Rule 6: workspace lists are complete.** Where the policy lists compartment IDs or full workspace ARNs, compare each list with the workspaces the key is attached to. Every attached workspace must appear in each list.